**The Voyage AI quickstart in Claude Platform's embeddings guide**

The quickstart is a brief Python retrieval example built on the `voyage-4` embedding model. Its corpus has six short documents on unrelated topics: the Mediterranean diet, photosynthesis, 20th-century innovations, rivers, an Apple conference call and Shakespeare. Each is converted into an embedding vector, and so is this query:

```python
query = "When is Apple's conference call scheduled?"
```

A nearest neighbor search over the vectors returns the fifth document, which gives the schedule for Apple's call on fourth fiscal quarter results.